A florist steps away for lunch, comes back to review post previews in chat, and worries that the pictures will have turned into broken placeholders. The canva-creator skill in Anthropic's small-business plugin is written to prevent this: it tells Claude to export every Canva design after generation and before showing previews.

The reason lies in the thumbnail that comes back with an autofill response, the call that fills a brand template to create a design. That link, at `design.canva.ai/...`, is a short-lived authenticated CDN URL. It expires within minutes, and after expiry it renders in a markdown image as a broken "Show Image" placeholder.

The skill's Canva API reference describes the output of `POST /exports` as a permanent URL, safe to embed in chat previews, attach to HubSpot posts and share with the owner.